Kenji, a sales director at a software company, has a finished market sizing from Claude that covers his whole industry. The totals are useful, but his team sells only to mid-sized firms, and he is about to start a separate round of manual research on that slice.

He can instead continue the same conversation in Claude Cowork, the workspace in Claude where the sizing was made. A follow-up prompt can go deeper on the most attractive market by focusing the research on a particular vertical, company size or geographic sub-market. For company size, Kenji writes:

```
Drill into the mid-market segment (100-500 employees). What's the specific opportunity there and who's winning that space?
```

A colleague responsible for one industry or one region could name that vertical or sub-market in place of the employee range.